**The `created_at[...]` filters on List Events (Amazon Bedrock)**

`created_at[gt]`, `created_at[gte]`, `created_at[lt]` and `created_at[lte]` are optional date-time query parameters on the beta List Events endpoint for Managed Agents sessions on Amazon Bedrock. The `gt` (after) and `lt` (before) forms are exclusive, while `gte` (at or after) and `lte` (at or before) are inclusive. Although the names say "created", each one is compared against the event's `processed_at` value.

```
GET /anthropic/v1/sessions/{session_id}/events?created_at[gte]=2026-01-15T00:00:00Z&created_at[lt]=2026-01-16T00:00:00Z
```